**Ever since I lowered `max_tokens` on our Claude agent, `thread_not_found` shows up more often. Coincidence?**

It may well be connected. A message thread (Messages API beta) can be continued only if the API stored the previous turn, and one case where it doesn't is a response that ended in a tool call cut off by `max_tokens`. The next continue request then gets `thread_not_found`, even though the 5-minute expiry hasn't passed. A turn written by a fallback model is another example of one that goes unstored. The same error can come from your side, when new messages add something the stored conversation can't take, such as the first image in a conversation that had none. In each case, replay the full conversation in a new create request.